**Our MCP server's domain has an umlaut in it, and the staging copy resolves only on the office network. Will either address work for a workload authorization grant?**

Neither fits as written. In Claude Managed Agents, a `wag` credential (workload authorization grants, in beta and available by request) requires an `mcp_server_url` whose hostname is both public and ASCII. The umlaut breaks the ASCII rule, and the office-only name isn't public.

The remaining format rules for that `https` URL are short: use the default port, don't end the hostname with a dot, and leave out any username or password. Exposing the staging server through an MCP tunnel is no workaround, because the URL of a `wag` credential can't point to an MCP tunnel. An address such as `https://mcp.example.com/mcp` has the right shape.